`command not found: claude` is the family of errors a shell prints when the Claude Code install has finished but the shell can't locate the `claude` program. The wording depends on the platform:

- macOS: `zsh: command not found: claude`
- Linux: `bash: claude: command not found`
- Windows CMD: `'claude' is not recognized as an internal or external command`
- PowerShell: `claude : The term 'claude' is not recognized as the name of a cmdlet`

The fix is to verify and correct your PATH. One exception applies on Windows: if the error began right after Claude Code updated, restore `claude.exe` from its backup.